**Q: I want our Claude org's plugins out of Claude Code but still usable in Claude. I figured turning off Cowork would do it. Right?**

No. Turning off Cowork for your Claude Team or Enterprise organization has no effect on the sync of skills and plugins to Claude Code.

Turning off Skills does stop that sync, and it also removes the skills and plugins that already synced to Claude Code. That is broader than what you want, though, since plugin marketplaces require Skills to be enabled.

To keep skills and plugins in Claude and stop only the sync, set both `syncClaudeAiSkills` and `syncClaudeAiPlugins` to `false` in Claude Code managed settings.